The address `mcp.aiven.live` is where the connector named Aiven connects. That connector ships together with two skills, one about reaching a first working service and one about managed PostgreSQL. Their names are `aiven-getting-started` and `aiven-postgresql`. One connector plus these two skills make up what is included in the Aiven plugin, listed in the Claude plugin marketplace on claude.com.